"Invalid webhook signature" is the response that a Zoom Team Chat chatbot's webhook endpoint should give to a manual curl POST, according to the Team Chat webhook guide in the Zoom plugin (anthropics/knowledge-work-plugins). Webhooks from Zoom include the `x-zm-signature` and `x-zm-request-timestamp` headers used for verification, while the guide's test request sets only a content type:

```bash
curl -X POST "$WEBHOOK_BASE_URL/webhook" \
  -H "Content-Type: application/json" \
  -d '{"event":"test"}'

# Expected response: "Invalid webhook signature" (this is correct!)
```

The guide treats that failure as the correct result of the test.